Inside a stream, client-side fallback (the beta Claude SDK middleware for retrying refused requests on other models) covers only part of the refusals. Where it does retry, it adds the fallback model's events to the stream the app is already reading. Where it doesn't, the refusal is left unretried. Installing the middleware therefore doesn't remove the need to inspect the stop reason. The Client-side fallback reference page lists the refusals that aren't retried in a stream.